Teams that already review changes through pull requests can manage their Claude plugins, the installable bundles of skills and connectors, in the same way. An edit goes through the usual PR process, and once it merges, users receive the update automatically. The setup behind this is a private GitHub repository connected as the organization's plugin marketplace, and the capability is called GitHub sync.